A gateway behind `ANTHROPIC_BASE_URL` can hold a response open with keep-alive pings while Claude Code's stream watchdog, which aborts stalled response bodies, waits it out. A Python Agent SDK host can tell the session is alive during that wait, so it need not end the session over silence. Versions of Claude Code earlier than v2.1.257 ceased sending the signal 5 minutes after the last real stream event. The signal is a series of `ping` `StreamEvent` messages, delivered when the host enables `include_partial_messages`.

```python
from claude_agent_sdk import ClaudeAgentOptions

options = ClaudeAgentOptions(
    include_partial_messages=True,  # yields StreamEvent messages
)
```